**Isn't Teach For America's whole mission bringing AI into schools? I assumed so because it worked with Anthropic on the AI Fluency for K-12 Educators course.**

Its mission is broader than that and is about leaders and children. Teach For America's mission is to find, develop, and support extraordinary leaders to transform education and expand opportunity for all children. It is a leadership development organization, and it works to ensure every child has the foundation to learn, lead, and thrive. AI enters through the partnership: Teach For America joined Anthropic to produce the Claude Academy course AI Fluency for K-12 Educators, and the two share a commitment to expanding AI Fluency and helping educators use AI effectively, efficiently, ethically, and safely in their teaching.